**Sharing a cluster with other sandbox users**

A GKE cluster may host applications besides self-hosted Claude Managed Agents that also rely on the Agent Sandbox add-on. During the change from `v1alpha1` to `v1beta1`, the objects belonging to those applications are migrated ahead of your own cluster-wide pass. That pass, which applies an empty patch to sandboxes, claims, templates, and warm pools in every namespace, is step 4 of the move.